**Reviewing a teammate's pull request that adds Claude's thinking titles. They treated it as a regular parameter that works on any model. Fair?**

Not quite, for two reasons. Thinking titles, the brief status lines that say what Claude is working on during its reasoning, are a beta feature, and they are offered on select models rather than every model. Check that the model in the pull request is a supported one; `claude-opus-5-6`, `claude-sonnet-5-6` and `claude-haiku-5-5` are examples that are.

Also confirm that every request carries the required beta header, `thinking-display-titles-2026-12-01`. In the Python SDK that means calling `client.beta.messages.stream` with `betas=["thinking-display-titles-2026-12-01"]`. If the code sets `display` to `"titles"` and leaves the header off, the Messages API returns a 400 error.